After switching from release 0.15.0 to 0.20.0, the server behind an insurance broker's quote-drafting agents refuses to come up. The team carried its old configuration over unchanged, including a line that controlled how model calls were labeled.

That line is the likely cause. For self-hosted Claude Managed Agents upgraded from 0.15.0 or earlier, the server doesn't start while either of these is present:

- the setting `inference.attribution`
- the variable `CMA_INFERENCE__ATTRIBUTION`

The fix is deletion. The team checks for both spellings, removes whichever it finds, and starts the server again. In releases after 0.15.0, every model call to the Claude API includes session, agent and environment IDs, so those identifiers accompany the broker's calls once the old setting is gone. Removing it before the upgrade avoids the failed start altogether.